**Publishing skills, commands, and agents under one listing**

A developer with a folder holding, say, a few skills, a command, and a reference to an MCP server can publish them all in Anthropic's directory as a single plugin. Agents and hooks can go in the same folder. The source is a GitHub repository, which has to be made public before the listing can go live. In the developer portal at claude.ai/directory/manage, this kind of submission, the main one, is called **Plugin bundle**.